Bracket access, the `obj["key"]` form used with dictionaries, raises `TypeError` on a Claude Models API model object in the Anthropic Python SDK. It fails on the nested `capabilities` object too, because every field is a typed attribute. Dot notation is the form that works, as in this example where `client` is an SDK client instance:

```python
m = client.models.retrieve("claude-opus-4-8")
if caps := m.capabilities:
    caps.structured_outputs.supported   # works
    # caps["structured_outputs"]        # raises TypeError
```